**Routing workflow**

A routing workflow is a design pattern for applications built with Claude. It works in two stages: the user's input is first sorted into a category, and it is then sent to a specialized processing pipeline built for that category. The pattern exists because AI applications often receive several kinds of requests, and each kind calls for its own approach. Categorization always comes before the specialized processing, since the category decides which pipeline handles the request.